**When Claude seats were provisioned with employee IDs**

Provisioned Claude accounts that carry an employee-ID-style identifier instead of the person's normal address may trace back to SCIM reading `userPrincipalName` from Microsoft Entra ID. The remedy is to have SCIM use `mail`. An admin of an Enterprise plan or SCIM-provisioned Console organization shouldn't stop there, because updating the SCIM mapping without checking the SSO claim, or the reverse, is a common issue. Both the provisioning mapping and the SSO email claim need to be reviewed and updated until they match.